**Do the artifact panel keys only work for Claude's templates?**

*I figured keyboard navigation was only built for Docs, Slides, and Design. My new artifact didn't come from any template, so do I need different keys to get in and out?*

No, the keys are the same. Moving in and out of the artifact panel works identically for every new Claude artifact that you open from a conversation, whether or not it was made from a template. Tab to the artifact, press Return (Enter on Windows) to open it, Tab through the header and into the content, and use Escape to move back outward. The exception is legacy artifacts, which have controls at the top of the panel to view the code, copy the content, or download it. They lack the Escape route out of the content.